Priya's manufacturing company keeps its buckets in a shared storage project, separate from the project that uses Claude on Google Cloud's Agent Platform. She tries to reattach a bucket she detached that morning and gets HTTP 409.

The Claude API beta endpoint Update Google-Managed Project Data Controls, `POST /v1/organizations/providers/google/projects/{project_number}/data_controls`, returns `storage_in_use` (HTTP 409) when a bucket is already in use or was in use recently. The fix is to name a different bucket.

Each entry in the `buckets` map of the `storage` parameter has two fields. `bucket_name` is the bucket's Cloud Storage name. `project_number` is the number, as a decimal string, of the Google Cloud project that holds the bucket, which for Priya is the shared storage project:

```json
{
  "storage": {
    "type": "enabled",
    "buckets": {
      "eu": {"project_number": "210987654321", "bucket_name": "plant-claude-eu-2"}
    }
  }
}
```

Her organization must have proved that it owns that project too, or the endpoint returns `gcp_project_not_verified`.